**`content_mode` set to `content`**

`traces.content_mode` controls whether Anthropic Python SDK OpenTelemetry spans (beta) include prompts and responses. Setting it to `content` adds `gen_ai.system_instructions`, `gen_ai.input.messages`, and `gen_ai.output.messages`.

```python
content_client = anthropic.Anthropic(open_telemetry={"traces": {"content_mode": "content"}})
```

The environment variable `ANTHROPIC_OPEN_TELEMETRY_TRACES_CONTENT_MODE=content` does the same for every client. Prompts and responses often hold user data, and after export they live under your backend's retention policy, not Anthropic's. Keep production on `metadata_only`, the default, unless your data-handling policy covers exporting prompts.